Deshawn works on a company-managed Windows PC. His IT department deployed the sandbox's network filters with its own tooling and told him they sit in a custom group with its own identifier. He needs his sandbox configuration to point at that group.

The Anthropic Sandbox Runtime (srt) has a Windows-only setting for this, `windows.sublayerGuid`. Its value is the GUID of the Windows Filtering Platform (WFP) sublayer under which the filters were installed. Deshawn asks IT for the GUID and puts it in the `sublayerGuid` key of the `windows` block.

His case is the only one that calls for the setting: it is set only when enterprise tooling installed the filters under a custom sublayer. A colleague whose filters were not placed under a custom sublayer omits the key, and srt then uses its compile-time default.